Saving the Inference hooks settings after inspection has been suspended has a side effect, even when nothing is changed: inspection will no longer resume on its own. Generating a new signing secret does the same, and an administrator must then re-enable inspection. Without either action, inspection comes back automatically when the organization's endpoint gives Anthropic's test request a valid allow or deny answer, no sooner than 3 minutes after the trip, and an administrator can still re-enable it manually. These rules govern the Inference hooks circuit breaker, whose trip appears in the Claude Compliance API as `inference_hooks_circuit_breaker_tripped`.